**Q: Inherited a repo that calls Claude on Google Cloud. How do I confirm it's the Anthropic managed service?**

Look for any of these three signs, each of which points to Claude Models on Google Cloud (Anthropic managed), the service where Anthropic operates the Claude API:

1. The code uses the Python SDK client `AnthropicGoogleCloud`.
2. The request URLs use the host `claude.googleapis.com`.
3. The Claude Platform page of the Google Cloud console shows you the option labeled Anthropic managed.

In a Python repo, the first sign looks like this:

```python
from anthropic import AnthropicGoogleCloud

client = AnthropicGoogleCloud()
```

The check is worth making because Google Cloud also offers a second Claude service, Google managed, and its setup is different.